The Looker plugin is an entry in the Claude plugin marketplace on claude.com. Its listing describes it in one sentence: "Connect to Looker and interact with your data using LookML." In practice that names two things the plugin does, which are establishing a connection to Looker and letting users work with their data through LookML. The marketplace marks the plugin "Anthropic verified".